**Q: Before I hand-roll a dispatcher for Claude's desktop actions, is there anything in the SDKs that I should start from?**

Yes, if you work in Python or TypeScript. Both of those Claude SDKs include a computer toolset class for `computer_toolset_20260801`, the toolset version of the computer use tool that gives Claude screenshot, mouse and keyboard control. The class is in beta. The recommended start is the SDK toolset route: begin from a partner's integration, or work with the computer toolset class. Handling the tool calls yourself is the alternative. In that case your code reads the `tool_use` blocks carrying `"toolset_name": "computer"`, runs them in order, and returns a `tool_result` block for each.